**Tweaking a prompt by feel**

Marisol builds internal tools at a logistics company. She keeps rewording a prompt for Claude, pasting in whatever request comes to mind, and deciding by gut whether the answer looks better than yesterday's. After a week she cannot say whether the prompt has improved.

She needs a custom prompt evaluation workflow, as taught in the Claude Academy course "Claude with Amazon Bedrock". Such a workflow begins with two steps. The first is to define a clear goal for the prompt. The course's example goal is to take a task description and return only AWS-specific Python code, JSON configuration, or a regular expression. The second is to generate test data, meaning example inputs that get fed into the prompt and sent to Claude. Running evaluations and measuring the prompt's performance come after those two steps.